**Installing the claude-api skill as a Claude Code plugin**

*Our team manages everything through plugins. Does the Claude API skill come in that form, and what are the exact commands?*

It does. The `claude-api` skill, Anthropic's open-source Agent Skill with Claude API reference material, can be added as a Claude Code plugin in two ways. One is to ask Claude Code to handle it:

```text
Install the claude-api plugin from the anthropics/skills plugin marketplace
```

The other is manual: add the marketplace first, then install the plugin.

```text
/plugin marketplace add anthropics/skills
/plugin install claude-api@anthropic-agent-skills
```

Watch the names. You add `anthropics/skills`, but the install command refers to `anthropic-agent-skills`.